**Four parts that make a function callable by Claude**

To turn your own function into something Claude can call in the Claude Agent SDK, you supply four things: what it is called (name), what it does (description), which arguments it accepts (input schema), and the code that runs (handler). TypeScript developers pass these four to the `tool()` helper, and Python developers use the `@tool` decorator.

```typescript
import { tool } from "@anthropic-ai/claude-agent-sdk";
import { z } from "zod";

const echoLatitude = tool(
  "echo_latitude",                 // name
  "Repeat a latitude back",        // description
  { latitude: z.number() },        // input schema
  async (args) => ({               // handler
    content: [{ type: "text", text: `Latitude: ${args.latitude}` }]
  })
);
```